**Two places for CAs on a tunnel**

Adding a new certificate authority (CA) to a Claude Enterprise MCP tunnel takes one of its two places. An engineer using "Your own server certificate" therefore checks whether a CA created earlier for that option is still active on the tunnel, and keeps using its `ca.crt` if so. With "Your own CA", an earlier CA for that option must pass two tests: it is active on the tunnel, and the setup component hasn't refused it. Several clusters sharing one CA is such a case. Either way, reuse replaces creating and adding a CA.